**Two of us sometimes edit the Claude IP allowlist: me by script, my colleague in settings. What stops my script from overwriting her change?**

The version field does. Each write to `POST /v1/organizations/ip_allowlist` (Admin API, beta) must include the `ip_ranges_version` from your read, a string that identifies the list you saw. If that version no longer matches the stored list and your request would change the list, the API returns 409 and saves nothing, so her edit stays. Handle the 409 by reading the list again, applying your change to the fresh ranges, and sending the result with the fresh version. Pairing the new version with your old ranges would drop whatever she added, because a write replaces the whole list.